Claude identity verification accepts original, physical government-issued photo IDs from most countries. Common examples are a passport, a driver's license or state/provincial ID card, and a national identity card. Whichever document is used, it must be issued by a government, clearly legible, undamaged, and not expired, and it must include a photo of the person who is verifying.